Priya has just taken over support duty for her team's video features, and she wants to know which problems developers run into again and again before the first ticket arrives. Anthropic's knowledge-work-plugins repository on GitHub contains a partner-built Zoom plugin, under `partner-built/zoom-plugin`, and its video-sdk skill includes a reference file for this purpose. The file, `skills/video-sdk/references/forum-top-questions.md`, is titled "Forum-Derived Top Questions (Video SDK)" and is meant to be used as a checklist of what developers repeatedly ask about the Zoom Video SDK. It groups the recurring topics under routing questions to ask first, signatures, lifecycle ordering, rendering and events, the UI Toolkit, and React Native or Flutter. Priya can read down those headings and check each incoming problem against them.